# Worked Example: Reviewing Software for a Regulated Environment

A quality reviewer is assessing software that will support regulated life sciences manufacturing. Anthropic's Enterprise AI Transformation Guide for Life Sciences says such software must meet Good Practice (GxP) expectations, along with 21 CFR Part 11 for electronic records and signatures. The reviewer turns the guide's criteria into three checks.

**Check 1: validation.** The reviewer asks whether validation is appropriate to the system's risk. A verbal assurance would not satisfy this check, because the guide calls for documented evidence that the system does what it is intended to do.

**Check 2: the audit trail.** Next, the reviewer looks for a trail showing who did what and when, and tests it against three properties from the guide.

| Property | Reviewer's question |
|---|---|
| Tamper-evident | Would tampering with the trail be evident? |
| Attributable | Can each action be attributed to someone? |
| Readily searchable | Can entries be found readily? |

**Check 3: data integrity.** The guide's standard here is ALCOA+, a set of data integrity principles. The reviewer examines the records to confirm that they remain attributable, legible, contemporaneous, original and accurate. Attribution therefore comes up twice in the review, once as a property of the audit trail and once as a property of the records themselves.

The guide's advice is to build for these criteria from the start, so the reviewer raises the three checks while the architecture is still being designed.